**Q: MCP tunnel stack for Claude Enterprise, deployed with Kustomize. Which certificate option?**

Your own server certificate. Deploying the tunnel stack with Kustomize requires it, and so does deploying with `kubectl apply`. The other two options, a setup token or only your own certificate authority (CA), don't meet that requirement.

In practice, you create the CA, and an Owner or Primary Owner adds it in claude.ai. You also issue the server certificate for the stack's proxy, then check and renew it over time. The CA key stays in your own certificate system. The stack needs a connect token, but it needs no setup token and no access to `api.anthropic.com`.